A video game studio runs a production assistant on Amazon Bedrock's `bedrock-runtime` and calls Claude through the Converse API. The assistant has grown to 150 tools, and the team wants Claude to load only the few that each request needs.

The tool search tool does this: Claude searches the tool catalog and pulls in matching definitions on demand. On Amazon Bedrock (`bedrock-runtime`) it works through the InvokeModel API and is not offered through the Converse API, so the studio has to make these calls with InvokeModel.

Platform coverage is otherwise broad. The tool search tool is available on the Claude API, Amazon Bedrock, Claude Platform on AWS, Microsoft Foundry, and Claude Models on Google Cloud in both its Anthropic managed and Google managed forms. If the studio later moved the assistant to one of those platforms, the feature would be available there as well.